An integration developer named Priya is filling in a request template in her team's HTTP client, which asks her to mark each header as mandatory or not. The request pulls one document out of a Claude project, and she is unsure what belongs in the header table.

She is calling Get project document content in the Compliance API, `GET /v1/compliance/apps/projects/documents/{document_id}`. Two headers are listed for it. The first, `anthropic-version`, is a string. The second, `x-api-key`, is also a string but is marked optional.

Priya therefore enters `anthropic-version` as a regular header and `x-api-key` as an optional one. The endpoint's example request omits `x-api-key` and sends these two headers:

```
anthropic-version: 2026-10-21
Authorization: Bearer $ANTHROPIC_COMPLIANCE_API_KEY
```